`scripts/sample_size_calculator.py` is the calculator script used in Step 4 of the clinical-trial-protocol skill from Anthropic's anthropics/healthcare repository. Claude is instructed to ask the user for statistical parameters and run it before generating Section 9 of the protocol. For a continuous endpoint the command has this form:

```bash
python scripts/sample_size_calculator.py \
  --type continuous \
  --effect-size [user provided value] \
  --std-dev [user provided value] \
  --alpha [user provided or 0.05] \
  --power [user provided or 0.80] \
  --dropout [user provided or 0.15] \
  --design [superiority or noninferiority] \
  --output waypoints/02_sample_size_calculation.json
```